**Q: getRaw vs sendRaw in the Zoom Video SDK Windows samples: what goes in and what comes out?**

A: The samples guide in the Zoom plugin for Claude sorts them into raw data capture and raw data injection, with three samples in each group.

The capture samples read media from a session:
- VSDK_getRawVideo takes remote video and outputs YUV420 frames.
- VSDK_getRawAudio takes session audio and outputs PCM samples.
- VSDK_getRawShare takes a screen share and outputs YUV420 frames.

The injection samples send your own media:
- VSDK_sendRawVideo takes YUV420 frames and feeds a virtual camera.
- VSDK_sendRawAudio takes PCM samples and feeds a virtual mic.
- VSDK_sendRawShare takes YUV420 frames and feeds a screen share.

Video and share content use YUV420 in both directions, and audio uses PCM.